**A thinking block from Claude came back with `"thinking": ""`. Is it an empty shell I can ignore?**

It has more in it than the blank string suggests. Here's one from a Messages API response with `claude-opus-5-6`:

```json
{
  "type": "thinking",
  "thinking": "",
  "signature": "EosnCkYICxIMMb3LzNrMu..."
}
```

The readable text is hidden by default, but the `signature` is there regardless. That value is an encrypted copy of the full thinking, and Claude can pick it up in a later turn. So when you continue the conversation, add the whole response to `messages` with the thinking blocks unchanged, empty ones included, and Claude keeps its earlier reasoning. The blocks are required when you return tool results.